Each month, a print shop's order-status tool rebuilds its stored Slack login from scratch, retyping the server address, client ID and secret just to record newer tokens. Claude Managed Agents (beta) makes that unnecessary. A credential in a vault, the store of logins for MCP tool servers, can be rotated in place, for example after a token refresh. The PHP SDK call is `credentials->update`, addressed by the existing credential's ID and its vault:

```php
$client->beta->vaults->credentials->update(
    $credential->id,
    vaultID: $vault->id,
    auth: [
        'type' => 'mcp_oauth',
        'access_token' => 'xoxp-new-...',
        'expires_at' => '2026-05-15T00:00:00Z',
        'refresh' => ['refresh_token' => 'xoxe-1-new-...'],
    ],
);
```

The `auth` array restates `'type' => 'mcp_oauth'` and supplies the new access token, a later expiry and the new refresh token. That refresh token stays nested under `refresh` rather than moving to the top level.